Oskar, a systems administrator, uses kitty and keeps his long-running shells inside GNU screen. A Claude Code mod he installed shows a network map as a picture when he runs Claude Code directly in kitty, yet inside screen the map becomes a line of dimmed text. It happens again when he attaches to a background session.

Both outcomes are expected for a mod's `Image` element, which draws a PNG or raw pixels. A session running inside GNU screen shows the `Image`'s `alt` text in any terminal. Every background session shows the `alt` text as well, whatever terminal it's attached from.

To see the map, Oskar should use a session that isn't a background session and isn't inside screen. Setting `CLAUDE_CODE_FORCE_TERMINAL_IMAGES` to `1` inside GNU screen makes things worse, because he would get no picture and a box in place of the `alt` text.